Every month a finance associate explains the same comparison to her AI assistant from scratch: which tables to use, which gaps are large enough to flag, and how the CFO likes the results laid out. She wants to stop repeating herself and get a consistent result. In Anthropic's Claude Cowork maturity model, from the guide "Deploying Claude across your organization," the answer is Level 2: turning the task into a skill. A skill here is one markdown file that runs the same task the same way every time. The guide illustrates this with a `/variance-analysis` skill that knows the team's tables, its thresholds and the CFO's preferred format. Level 2 builds on Level 1, where Claude creates something new from the user's files and tools. Her step up is to capture that repeated task in a single file.